A developer at an auction house pastes condition notes straight into a Claude API prompt, mixed into the same paragraph as instructions about not guessing. The template has become hard to read and hard to reuse across lots.

Anthropic's example prompts for reducing hallucinations share a layout worth copying. A short task statement opens the prompt. The material follows inside XML-style tags such as `<report>`, `<policy>` or `<documents>`, wrapped around a template variable like `{{REPORT}}`. The instructions about uncertainty, quote extraction or claim checking come after the tagged content.

```text
Write a catalog description for this lot.

<report>
{{REPORT}}
</report>

If you're unsure about any aspect or the report lacks necessary information, say "I don't have enough information to confidently assess this."
```

Each lot's notes replace `{{REPORT}}`. The closing instruction reduces hallucinations without eliminating them, so critical details still need validation.